An engineering manager oversees three very different codebases: an old billing service on Java 1.8 built with Maven, a newer service on Java 21 built with Gradle, and a folder of loose Java utilities with no build tool. She wants to know whether one Claude Code add-on can serve all three teams.

The Java LSP (Eclipse JDT.LS) plugin, which integrates the Eclipse JDT Language Server with Claude Code, supports Java versions 1.8 through 24. It works with Maven, Gradle, and standalone Java project configurations. Both Java versions fall within that range, and the three project layouts match the three supported configurations. One requirement is separate from the supported range: the plugin itself requires Java 17+ (JDK) and the `jdtls` binary, so the developers on the Java 1.8 service need those installed as well.